The FMP plugin for Claude spans several asset classes and data types. On the asset side, its tools cover stocks, ETFs (exchange-traded funds), crypto, forex (foreign exchange) and commodities. Beyond those markets, FMP also reaches SEC filings and economic indicators. The marketplace listing ends its list of coverage with "and more," so these categories are not the complete set.